Before committing to a launch date, the product manager of a language-tutoring app asks two things: is the hosted agent service she read about generally available, and can the company reach it through a provider other than the Claude API?

The service is Claude Managed Agents, and its status is beta. Its beta header is `managed-agents-2026-04-01`. It is offered in beta on four platforms: the Claude API, Amazon Bedrock, Claude Platform on AWS, and Claude Models on Google Cloud (Anthropic managed). The operator depends on the platform. On Amazon Bedrock, AWS operates the service, and the agent's built-in tools run in your own AWS account or on your own machine, set up by following AWS's documentation. On Claude Platform on AWS and Claude Models on Google Cloud (Anthropic managed), Anthropic operates it.